**Is thinking optional on Claude Opus 5? I maintain a C# client where users pick the effort level, and there's also a "no thinking" checkbox.**

It is optional, with one restriction that your UI has to respect. Claude Opus 5 thinks by default, and its `OutputConfig.Effort` defaults to `high`. In the Anthropic C# SDK you opt out by setting `Thinking` to `ThinkingConfigDisabled`, which Claude Opus 5 accepts only when effort is `high` or lower.

A user who ticks the checkbox and also picks `xhigh` or `max` would produce a request that the Claude API rejects with a 400. Block that pairing before sending: either grey out the checkbox at those two levels, or limit the effort choices to `high` and below while the box is ticked.